The Anthropic Software Directory Policy requires Software listed for Claude (MCP servers, Skill folders, plugins, apps, and similar) to prioritize user privacy and the privacy interests of third parties. Developers must handle personal and other sensitive data responsibly, follow privacy best practices, and comply with applicable laws. Collection is limited too: Software may take from the user's context only the data necessary to perform its function. Extraneous conversation data must not be collected, even for logging purposes.